At a large bank, a developer saved `xhigh` as his effort level for Opus 5.5 in his Claude Code user settings, yet sessions on his work laptop run at a different level. Saving it again changes nothing.

The cause is precedence across settings files. Claude Code resolves the effort level for each model separately. It uses the highest-precedence file that sets either an `effortLevel` for that model under `modelSettings` (the per-model key) or a top-level `effortLevel` that applies to that model. An `effortLevel` in managed settings, which his organization deploys, outranks a level saved in user settings, even though his entry names the model.

A per-model entry beats a top-level `effortLevel` when both sit in the same file, but here they sit in different files. Files aren't the only factor: the `--effort` flag can also override a saved level.